Halfway through a contract, a retailer's associate general counsel finds that the terms for an AI service are unfavorable. The vendor's account team refuses to reopen the deal before it expires, and he wonders whether the review was wasted.

The `vendor-ai-review` skill in Anthropic's claude-for-legal repository treats renewals as leverage points. When a current agreement is unfavorable and the vendor won't renegotiate mid-term, the skill tells Claude to document the gaps now and flag them for the renewal. It gives the message for procurement: "This renewal should not close without AI addendum addressing [list]."

The list is filled with the gaps that the review found, and the AI addendum is the contract document meant to address them. The counsel's next move is to pass that note to procurement so the issues are on record before renewal talks begin.